The profit figure at Adaeze's catering company looks healthy, but her staff have been spending on company cards all month and she doubts that all of it has reached the books.

The month-end-prep skill in Anthropic's Small Business plugin uses Ramp and Expensify for card spend and expense detail, closing the gap between what was actually spent and what has been coded. It pulls outstanding transactions and unsubmitted expenses, and anything uncoded is flagged as an open item in the close packet so that it doesn't disappear. The skill's example looks like this:

```
Open items:
  USD 4,180 in Ramp card spend, 23 transactions, not yet coded
  USD 610 in Expensify reports submitted but not approved
```

The skill's reason is direct: an owner who closes the month without seeing those items closes on a number that is wrong.